**I revised my custom Claude skill. I assume I POST to `/v1/skills` again and point my agents at the new ID?**

That call is Create Skill, which makes a skill. For a revision of one that already exists, the Claude Platform Skills API has Create Version, `POST /v1/skills/{id}/versions`:

```
POST /v1/skills/skill_abc123/versions
```

The new version sits under the existing skill's ID. In Managed Agents, an agent's skill reference selects a version through its `version` field, which accepts `"latest"` or a specific version number. The field is optional and defaults to `"latest"`.